A C# app for a bicycle shop answers repair questions with Claude Opus 5 and sends `thinking: {"type": "disabled"}`. When the developer tries raising the effort mid-chat for a gear-shifting puzzle, the API returns a 400 error saying that effort cannot change when thinking is disabled.

Per-message effort (beta, header `mid-conversation-output-config-2026-07-01`) changes the level through an empty `system` message carrying `output_config.effort`. The error arises in these combinations:

- Claude Opus 5 or Claude Haiku 5.5 with `thinking: {"type": "disabled"}`
- Claude Sonnet 5.5 with `thinking: {"type": "between_tools"}`

Either of two fixes works. The request can omit the `thinking` field, which is named `Thinking` in C# and Go, or it can send:

```json
"thinking": {"type": "adaptive"}
```